To save storage, a lab-protocol writing tool overwrites each job's saved output whenever a newer bulk result arrives. That habit matters once a long protocol needs a third round.

The tool relies on Resumable Messages, a Claude API beta (header `resumption-2026-10-08`), to continue paused turns through the Message Batches API. Claude Opus 5.6, like the other supported models, needs its earlier output in order to continue. A resuming batch request therefore ends with a single `assistant` message containing the `content` blocks from every response in the turn. For a third round, that means the blocks from the first and second responses together in one message, not just the second response's blocks and not two separate messages.

The tool should append blocks instead of replacing them. One case differs: if no block is complete yet, the request carries the token and adds no `assistant` message.